A contractor named Adaeze inherits a folder that an AI agent produced over a weekend. Alongside the application code are several files she didn't expect, and she needs to know which one records what is done.

The folder came from the Autonomous Coding Agent Demo in Anthropic's claude-quickstarts repository. After a run, a generated project directory contains:

```
my_project/
├── feature_list.json         # Test cases (source of truth)
├── app_spec.txt              # Copied specification
├── init.sh                   # Environment setup script
├── claude-progress.txt       # Session progress notes
├── .claude_settings.json     # Security settings
└── [application files]       # Generated application code
```

The file she wants is `feature_list.json`, which holds the test cases and is the source of truth. For background, `claude-progress.txt` has session progress notes and `app_spec.txt` is a copy of the specification. The script `init.sh` sets up the environment, and `.claude_settings.json` holds security settings.